**New to Claude Enterprise: what's a "project," and what can the API show me about one?**

A project groups related chats together with custom instructions, knowledge base content, and attached files or text documents. The Compliance API covers projects with four endpoints:

- **List projects** pages through project metadata.
- **Get project details** returns one project's details.
- **List project attachments** enumerates what is attached to a project.
- **Get project document content** returns a document's plain text.

Projects in the new projects experience, in which Claude runs the work in remote sessions, come back through these same endpoints. Access is limited to Claude Enterprise organizations and needs a Compliance Access Key with the `read:compliance_user_data` scope. An Admin API key gets 403 Forbidden.